Anthropic's article "Build responsive web layouts" (October 10, 2025) divides responsive design work between two products. Claude.ai is recommended for quick prototyping: it needs no setup, helps with learning responsive patterns, and generates boilerplate HTML and CSS that can be adapted to a project. Claude Code is recommended for refactoring existing codebases. Once the layout issues are described to it, the article says, it scans the stylesheets, identifies viewport-specific problems and implements targeted fixes directly in the files.